**Q: How does a Zoom transcription bot on Linux get from "meeting starts" to a saved transcript?**

The Meeting SDK Linux guide in the Zoom plugin (part of Anthropic's knowledge-work-plugins repository) describes a transcription bot whose goal is to join meetings and transcribe conversations in real time. Once the meeting starts, the bot authenticates and joins through the Meeting SDK. It then starts raw recording, which enables access to raw data. Audio arrives as a PCM stream at 32kHz, delivered through the `onMixedAudioRawDataReceived` callback. The bot sends that audio on to a transcription service, and the final step is to store the transcript.